`runner.abort()` stops the Claude Managed Agents (beta) session tool runner in TypeScript. It is attached with `.finally` to `followSession`, the event loop the developer writes, while `runTools` iterates over the runner. A separate `AbortController` supplies the signal that `followSession` passes to its requests.

```typescript
const stop = new AbortController();
try {
  await Promise.all([runTools(), followSession(stop.signal).finally(() => runner.abort())]);
} finally {
  stop.abort();
}
```

The abort fires the moment `followSession` returns. For that reason the function has to reconnect after a dropped stream and return only when the turn has truly ended.